**Does every `...Streaming` method have a plain twin?**

*I figured the `Streaming` suffix in the Anthropic C# SDK only exists to tell two versions of a method apart, like `Create` and `CreateStreaming`. So can I always drop it?*

Not always. The SDK puts the `Streaming` suffix on the name of every streaming method, including those that have no non-streaming variant. The suffix tells you how the method responds, and it doesn't promise a counterpart. `client.Messages.Create` and `client.Messages.CreateStreaming` happen to be a pair.

A streaming method returns a stream of response chunks. You can process each chunk individually as soon as it arrives, without waiting for the full response. These methods generally correspond to SSE (server-sent events) or JSONL (JSON Lines) responses.